Omar is sketching a study-helper chat window and has been labelling saved lines "student" and "bot" in his own data. Before wiring it to Claude on AWS, he needs the labels the service works with.

Conversations with Claude on Amazon Bedrock use two main message types. A user message has the role `"user"` and holds content to feed into the model. An assistant message has the role `"assistant"` and holds content the model has produced. In his chat window, the student typing "Define quantum computing" is the user message, and the AI's reply is the assistant message.

Written as Python dictionaries for boto3's `converse` method, the student's line looks like this:

```python
{"role": "user", "content": [{"text": "Define quantum computing"}]}
```

Omar maps "student" to `"user"` and "bot" to `"assistant"`. Both types share one structure, a role plus a content list.